**Estimating non-reasoning output in the TypeScript Agent SDK**

Subtracting `thinking_tokens` from `output_tokens` gives an approximate count of output that was not reasoning. In the Claude Agent SDK for TypeScript, `thinking_tokens` measures internal reasoning along with the thinking-block delimiters, and it serves observability only, because billing follows the authoritative `output_tokens` total. From TypeScript SDK v0.3.228 (bundling Claude Code v2.1.228), it is currently the sole field in the billed-output breakdown on `Usage`, named `output_tokens_details`.

```typescript
function approxNonReasoning(usage: Usage): number | null {
  const details = usage.output_tokens_details;
  return details === null ? null : usage.output_tokens - details.thinking_tokens;
}
```